**Annotated commit: "Disable URL fetching for the coding agent"**

This commit changes the Python SDK call that creates an agent in Claude Managed Agents (beta) on the Claude API. Previously the tools entry held only the toolset type, which enables every built-in tool. It now reads:

```python
agent = client.beta.agents.create(
    name="Coding Assistant",
    model="claude-opus-5-6",
    tools=[
        {
            "type": "agent_toolset_20260401",
            "configs": [
                {"name": "web_fetch", "enabled": False},
            ],
        },
    ],
)
```

**Effect.** Agents created by this call run on `claude-opus-5-6` with all built-in tools other than `web_fetch`, the tool that fetches content from a URL. Nothing else is disabled: `bash`, `read`, `write`, `edit`, `glob`, `grep` and `web_search` remain.

**Alternative considered.** Removing a tool is not the only control in a `configs` entry. An entry can also set `permission_policy`, which offers three kinds of handling for the tool's calls. They can run with no confirmation, they can require confirmation, or they can go to the server, which evaluates each one. A policy suits a tool that should stay usable under supervision. This agent has no use for `web_fetch`, so the commit turns it off.

**Note for sibling services.** Teams that repeat this change in another language will not find the lowercase field names everywhere. The C# and Go SDKs capitalize them as `Configs`, `Name` and `Type`, and name the policy `PermissionPolicy`. In the Java and PHP SDKs, the policy field is `permissionPolicy`.